**"zoom_video_sdk_api.h: No such file or directory"**

"zoom_video_sdk_api.h: No such file or directory" is a header include error in Zoom Video SDK for Linux builds. The Zoom plugin, a partner-built Claude plugin in Anthropic's knowledge-work-plugins repository, resolves it in its build-errors guide by adding two paths to CMake's `include_directories`: the project's `include` folder and the `zoom_video_sdk` folder inside it.

```cmake
include_directories(
    ${CMAKE_SOURCE_DIR}/include
    ${CMAKE_SOURCE_DIR}/include/zoom_video_sdk
)
```